**How long does a Claude–Microsoft 365 connection last before I have to sign in again?**

For work or school accounts, the Microsoft 365 connector for Claude relies on two kinds of token. Access tokens typically expire within 60-90 minutes under Microsoft Entra ID defaults, and they're refreshed automatically. Refresh tokens expire after 90 days of inactivity by default, and at that point you have to re-authenticate. An administrator can change that period with a token lifetime policy in Microsoft Entra ID.

You don't have to wait for expiry to cut the link: admins or users can revoke access at any time through Microsoft Entra ID. The connector neither sees nor stores passwords.